**Finding out who asked the 4 TB question**

Determining after the fact who asked the question that scanned 4 TB requires a record tying each warehouse query to its origin. Anthropic's data team gets that audit trail, along with cost attribution, by labeling every query with the surface, the conversation and, where Slack supplies it, the requesting user. This is not an access control, since nothing is enforced when the query runs. The practice is one of five permission measures the team described on August 13, 2026 for its Claude Tag analytics agent.